**Handoff note to the engineer taking over our Claude Fable 5.1 agent**

Hi Tomas,

One log stream deserves an explanation. Claude Fable 5.1 has preserved thinking, so the Claude API checks that each thinking block we send back still follows the same `system`, `tools` and messages. That's the prefix check. On this model a failure can produce a 400 error or no error at all. With no error, the failing blocks reach Claude, we pay for them, and Claude reasons from content that has since changed.

To see those silent cases, every request sends the beta header `thinking-binding-controls-2026-08-01` and we record `input_transformations` from each response. We deliberately leave `prefix_mismatch_behavior`, the setting that picks how failures are handled, unset. The header on its own adds the array and alters nothing in what the model receives.

Look for entries of type `thinking_mismatch_allowed`. There's one per block that failed and got through, so three entries mean three blocks. An entry might read `path` `"messages.1.content.0"` with `reason` `"prefix_binding_mismatch"`.

When entries appear, skip the usual suspects. Our scheduler varies `effort` and `max_tokens` by turn, tags requests with `metadata`, and sometimes sets `tool_choice`. None of those counts as a change, and neither do `model` or `thinking.display`. Search for edits to the system prompt, the tool list or earlier messages.

Someone will suggest setting `prefix_mismatch_behavior` to `"drop_block"` everywhere because dropped blocks aren't billed. The billing part is right, but dropping can still end up costing more, and blanket use hides errors. We reserve it for conversations recovering from a 400.

Ana